Passing some of the industry's most challenging model governance evaluations is a result that the compliance company Parcha claims for its tools. The company calls those tools bank-grade and compliant, and says they are both built and certified using Claude models. The claim appears in an Anthropic customer case study and comes from Parcha's CTO, Miguel Rios Berrios.